Who pays for spend that belongs to no claude.ai project? Settle that before billing departments from a Claude Enterprise report by project and project tag, a beta feature of the Usage and Cost Analytics API. Every claude.ai Research run puts part of its cost outside any project. Most usage that predates your organization's access to reporting by project lands there too. In the report, this cost sits under no project, marked by `null`.